**Element references in the browser use tool**

Element references, such as `ref_3`, are identifiers that let Claude point at a webpage element when it uses the browser use tool (`browser_toolset_20260801`) on the Claude API. They are best-effort. A highly dynamic page might not expose stable references: virtualized lists, canvas-rendered interfaces, and pages that re-render on scroll are the typical cases. On those pages, the models that support the tool, such as Claude Opus 5.5 and Claude Sonnet 5, fall back to taking screenshots and clicking by coordinates.